Bold white text on a colored background in a PowerPoint table's header comes from two places in the OOXML markup. Weight and text color go in `<a:rPr>`:

```xml
<a:rPr lang="en-US" sz="1000" b="1">
  <a:solidFill>
    <a:srgbClr val="FFFFFF"/>
  </a:solidFill>
</a:rPr>
```

The background fill goes in the cell's `<a:tcPr>`, where the orange `E67E22` is a placeholder to replace with a brand color:

```xml
<a:tcPr>
  <a:solidFill>
    <a:srgbClr val="E67E22"/>
  </a:solidFill>
</a:tcPr>
```

This is the "Header Row Styling" pattern of the PowerPoint XML Reference in the pitch-deck skill of anthropics/financial-services.